**After years of shipping support automation, my instinct is to lock down only the flows that absolutely can't fail and let the agent improvise elsewhere. Does that match what Cresta recommends?**

Yes, that is the Cresta team's advice from building Conductor, its agent builder on the Claude Agent SDK. On the question of which parts of an agent need to be deterministic, meaning governed by explicit business rules and controlled tool behavior, the team says to harden the enterprise-critical workflows that can never go wrong and leave the rest flexible. Cresta attaches a warning: otherwise "you won't end up with the interactive agentic experience you want." Renjie Li, Engineering Lead for Cresta Conductor, adds that going too deterministic creates "a giant decision tree trying to map out every possible branch."